**Q: What does Anthropic Interviewer collect? Just my answers?**

Your answers are one of four categories. For sessions of Anthropic Interviewer (the research survey tool on Claude Free, Pro and Max) completed on or after March 23, 2026, Anthropic collects:

- the responses you give during the interview
- any survey or study metadata associated with the session
- associated account data
- metadata about your participation, for example timestamps and session identifiers

Anthropic's collective name for all of this is "Study Participation Data". When you meet that term in Anthropic's privacy materials, it covers the account data and the metadata as well as the answers you gave in the interview.